A chain of dance studios recently moved its class-description writer from an Anthropic organization used directly with the Claude API to Claude Models on Google Cloud (Anthropic managed), where Anthropic runs the Claude API and the studio reaches it through a Google Cloud project. The bookkeeper asks the developer where the new setup's subscription and billing can be managed.

The answer is Google Cloud Marketplace, at https://console.cloud.google.com/marketplace. It is where the developer subscribed to the **Claude Models on Google Cloud (Anthropic managed)** listing during setup, and it is where the subscription and billing are managed afterward. The old Anthropic organization is independent of the new one and keeps its current billing.

If the bookkeeper finds a billing problem with the new setup, Google Cloud Support handles it, at https://cloud.google.com/support. Anthropic Support covers Claude itself, including models, API errors, and rate limits.